# Lint rules for a `computer_toolset_20260801` request

The Claude API's computer use tool gives Claude screenshot, mouse and keyboard control of a desktop that your application runs. Its current form is a toolset: one entry in `tools` that supplies 17 member tools such as `screenshot` and `left_click`. Several declaration mistakes can be caught before a request is sent, and this Python check covers three of them.

```python
OLD_PARAMS = {"name", "display_width_px", "display_height_px",
              "display_number", "enable_zoom"}

def lint(tools):
    problems = []
    for entry in tools:
        if entry.get("type") != "computer_toolset_20260801":
            continue
        for key in sorted(OLD_PARAMS & entry.keys()):
            problems.append(f"remove {key}")
        if entry.get("allowed_callers", ["direct"]) != ["direct"]:
            problems.append('allowed_callers must be ["direct"]')
        for other in tools:
            if other is entry:
                continue
            if other.get("type") == "computer_20251124" or other.get("name") == "computer":
                problems.append("conflicting computer tool in the same request")
    return problems
```

**Rule 1: no leftovers.** The five keys in `OLD_PARAMS` come from earlier computer use tool versions. A single one on the toolset entry makes the request return an `invalid_request_error`, so code migrated from an older version needs all five deleted.

**Rule 2: one permitted caller value.** `allowed_callers` is optional, and `["direct"]` is the only value it takes.

**Rule 3: no conflicting neighbor.** The toolset cannot share a request with a `computer_20251124` entry, and it cannot share one with any other tool named `computer`.

The linter deliberately accepts a bare entry. `{"type": "computer_toolset_20260801"}` is valid because only `type` is required, while `configs`, `cache_control` and `allowed_callers` may all be absent. It also accepts a partial `configs` object. That object is keyed by member name, and any member missing from it keeps `enabled` at `true` and `defer_loading`, the tool search setting, at `false`. Those defaults hold for all 17 members, `zoom` among them.